**Decision guide: matching a need to the Airtable plugin for Claude**

The questions below compare common needs with what the Airtable plugin's listing in the Claude plugin marketplace on claude.com states. The answers report the listing's own claims.

**Does the work require Claude to build structure in Airtable?**
The listing says the plugin makes Claude fluent in Airtable, and creating bases and schema is the first ability that it names.

**Does the work involve the data itself?**
Working with records is the second ability in the listing. The third is sharing UI for collaboration.

**Will people and agents need to look at the same thing?**
Airtable, as the listing describes it, joins structured data to visual surfaces that are "multiplayer," meaning that humans and agents share them. A team can check whether the view it wants is among those named: timeline, gallery, calendar, kanban or grid.

**Does the team rely on other systems?**
Databricks, Google Drive, Zendesk, Salesforce and Jira are the services that the listing names as targets of Airtable's sync integrations. The listing extends the claim to the rest of a user's stack without naming further tools, and it says enterprise governance backs all of this.

**Is an MCP server included?**
Yes. The official Airtable MCP (Model Context Protocol) server comes bundled with the plugin.